Monitoring that compares `enforcement_status` and `enforcement_actions` over time to catch restrictions and bans on end customers' user profiles has one platform exception. There, an open action sometimes appears in the fields and sometimes doesn't, which leaves `unrestricted` and an empty list on a profile that Anthropic has restricted or banned. The platform where you shouldn't depend on the two fields is Claude Platform on AWS.